**Claude Tag API: DELETE gave 503, the retry gave 404. Success or failure?**

For most resources, the outcome is the one you wanted: a `404` on the resent `DELETE` means that the resource is already gone. The original `503` couldn't tell you that, because in the Claude Tag API (beta, Claude Enterprise organizations only) a `503` doesn't say whether the change was stored.

Credentials need one more check. A Bundle credential gets another ID when a person replaces its secret in claude.ai, so the old ID can return `404` while the credential still exists. Before marking it deleted, list the Bundle's credentials and look for one with the same name and hosts.